# Design note: delivering Amazon Bedrock sign-in settings to Claude Desktop on 3P

**What has to be delivered.** Every Amazon Bedrock configuration for Claude Desktop on 3P names `bedrock` as `inferenceProvider`, includes a region, and carries exactly one credential source. In this design that source is in-app AWS sign-in through IAM Identity Center. `inferenceBedrockSsoStartUrl` turns it on and removes the need for the AWS CLI, and it must be accompanied by the SSO region, account ID and role name. The account ID goes in `inferenceBedrockSsoAccountId` as the 12-digit AWS account that IAM Identity Center assigns to users. Both keys are strings introduced in version 1.6259.0.

**Option A: a bootstrap server.** A bootstrap server delivers configuration values to the app from the address in `bootstrapUrl`. Two rules restrict what it sends.

* *Consent.* `inferenceBedrockSsoStartUrl`, `inferenceBedrockSsoRegion`, `inferenceBedrockSsoAccountId` and `inferenceBedrockBaseUrl` wait for the user's approval before they apply. The exception is a server whose address was set by machine-scoped device management. `trustBootstrapDelivery` overrides the default.
* *Origin pinning.* Claude Desktop discards a delivered `inferenceBedrockBaseUrl` whose origin differs from that of `bootstrapUrl`. Setting `bootstrapOidc` lifts this limit.

**Option B: direct configuration.** Values placed in an MDM (mobile device management) profile, the local configuration file or the Enterprise Admin Console need no approval, and the origin limit doesn't cover them.

**Decision.** This fleet is already enrolled in MDM, and its VPC endpoint has a different origin than the bootstrap server would have. The four SSO keys and the base URL therefore go in the MDM profile, where they apply without an approval step.